The backend of a homework-help site computes its beta headers from whichever tools are active right now. When a student finishes a unit, the site withdraws a tool, and the header that tool required drops off the list too.

This logic is wrong for tools defined in messages. Under the Claude API beta `inline-tools-2026-09-15`, a tool can be added by value through a `tool_addition` block in an appended `role: "system"` message. A later `tool_removal`, or a replacement definition under the same name, doesn't erase that message: the definition stays in the history. If the tool has a dated `type` that needs a beta header, that header must go on every later request of the conversation.

Compute headers from every definition the conversation has ever contained. Deleting the old definition message is no shortcut, because it is a history edit that stops earlier thinking from verifying.